**Seeing every built-in tool call versus letting the server decide**

A client of Claude Managed Agents (beta) may miss some built-in tool calls if the server is doing the evaluation. Under the `auto` permission policy, any call the server evaluates as safe simply runs, and the client gets no chance to review it. Teams porting Claude Agent SDK hooks (`PreToolUse`, `PostToolUse`) that must examine all built-in tool calls need a policy with no such gap. That policy is `always_ask`, set through the tool's `permission_policy` (`permissionPolicy` in Java and PHP, `PermissionPolicy` in C# and Go).